The containers linking a travel agency's booking tools to claude.ai are up, but the developer can't tell from that alone whether Anthropic accepted his credential.

For a Claude Enterprise MCP tunnel on Docker Compose, the answer is in the log of `tunnel-client`, the service that presents the connect token. He searches it with this command:

```bash
docker compose logs tunnel-client | grep -E "relay authenticated|at capacity"
```

A healthy result has two properties. It contains `relay authenticated` lines, which show that Anthropic accepted the connect token and which list his route names, the names he gave each internal server in the config, such as `docs` and `search`. It also contains no `at capacity` line.

If the output looks different, he looks up his case in the Check an MCP tunnel guidance. A passing result still leaves the domain and certificate to be proven by a tool call.